A platform administrator runs the MCP Inspector, a tool for connecting to and testing Model Context Protocol servers, on a Kubernetes cluster. He wants the cluster to know whether the Inspector is alive, and his first draft copies the session token into the probe definition so that the request can get past authentication.

The token is unnecessary. The MCP Inspector has a health endpoint for external orchestrators, such as a Kubernetes probe or a Docker Compose `healthcheck`. He points the probe at the web port, which is `6274` by default in the Docker image, and sends:

```
GET /healthz
```

The endpoint needs no token, and its whole response is:

```json
{"status":"ok"}
```

The endpoint lives on the web port, so it applies to the web mode. The Inspector's `--cli` and `--tui` modes have no web server.